**Q: Reviewing a teammate's Claude request that uses MCP. Where do connection settings belong, and where do tool choices belong?**

They go in two separate arrays. The MCP connector (beta) in the Claude Messages API is built from two components:

1. The **MCP server definition**, in `mcp_servers`, holds connection details for the Model Context Protocol server, namely its URL and authentication.
2. The **MCP toolset**, in `tools`, sets which tools are enabled and how they are configured.

The server's name links the two, as in these Python arguments to `client.beta.messages.create`:

```python
mcp_servers=[{
    "type": "url",
    "url": "https://example-server.modelcontextprotocol.io/sse",
    "name": "example-mcp",
    "authorization_token": "YOUR_TOKEN",
}],
tools=[{"type": "mcp_toolset", "mcp_server_name": "example-mcp"}],
```

For your review, a URL or token belongs in the first array, and a choice about individual tools belongs in the second.